**Decision guide: fast mode and the move to Claude Opus 5.6**

Fast mode is the premium-priced option that a request selects with `speed: "fast"`. On Claude Opus 5.6, that setting returns an error if fast mode isn't available for the request, so confirm availability before changing the model ID. Claude Opus 5.6 offers fast mode on Claude Models on Google Cloud (Anthropic managed) and on Claude Models on Google Cloud (Google managed).

**You use Claude Opus 5.5 or Claude Opus 5, and Claude Opus 5.6 lacks fast mode where you run.** Two options exist. Use Claude Opus 5.5 for the request, or send it to Claude Opus 5.6 at standard speed.

**You use Claude Opus 4.6.** Search the code for `speed: "fast"` even if requests have been running at standard speed. Claude Opus 4.6 can accept the setting and still run at standard speed, so it may have gone unnoticed. Wherever Claude Opus 5.6 has fast mode, the same requests are billed at premium prices.

**You have chosen standard speed.** The edit depends on the product:

- On the Messages API, delete `speed`, and delete the `fast-mode-2026-02-01` beta header if you send it.
- On Claude Managed Agents, delete `speed` from the agent's `model` object.

C# and Go spell these names `Speed` and `Model`.

**You use Claude Opus 5.5 on Microsoft Foundry.** The deployment determines the speed there, in place of the `speed` request parameter. Pick a `claude-opus-5-6` deployment for standard speed. If you need fast mode, keep your `claude-opus-5-5-fast` deployment.